**`none` beside the other three `tool_choice` options**

`none` is the one `tool_choice` option in the Claude Messages API under which Claude can't call tools. The remaining options all permit or require a call. Under `auto` a call is optional, under `any` Claude must call some tool that it picks, and under `tool` it must call the tool that the developer names. The types `any` and `tool` return a 400 error on Claude Fable 5.2 and 5.1, Claude Mythos 5.2 and 5.1, Claude Opus 5.6 and 5.5, and Claude Sonnet 5.6 and 5.5.